**The number of tools my agent has varies a lot between runs. Can the Claude Agent SDK decide for itself when on-demand loading is needed?**

Yes, set the environment variable `ENABLE_TOOL_SEARCH` to `auto`. Tool search, the feature that withholds tool definitions and lets the agent find them on demand, then starts out off, and definitions load upfront. It activates once the definitions that it is able to defer reach 10% of the model's context window. The switch isn't necessarily reversed afterward: after activating, tool search can stay on in that same conversation even if the deferrable definitions later fall below 10%. Note that `auto` differs from leaving the variable unset, which has tool search on from the start on supported models and platforms.